**Q: As a parent I'm worried. Isn't MagicSchool just a way for my kid to have AI do the thinking on homework?**

That is not how MagicSchool describes its student tools. Anthropic's case study on the Claude-powered K-12 platform says it helps teachers build responsible AI experiences for students. Instead of using AI to do their thinking for them, students turn to MagicSchool for early feedback on their assignments, or to generate images and get thought partnership that adds depth to their own work. All of this happens under their teachers' guidance. The case study calls these limits guardrails and says they help kids build AI habits grounded in integrity.